During an end-of-season rush, the developer of a travel-itinerary builder wants to lift the spending ceiling on a few busy agent jobs for the weekend and put it back on Monday.

The Monday step is impossible for sessions in Claude Managed Agents (beta). Removing a budget, done by passing `"budget": null`, goes one way only. A non-null `budget` is accepted only on a session that currently has one. Once the budget is gone it can't be re-added, and a session created without a budget can never gain one later.

A reversible version of the plan keeps the budget in place. Create each session with a budget, then replace its cap with a higher `max_list_cost` (an amount in cents, so "500" is $5) for the weekend. Lowering it afterward is allowed, provided the new cap is strictly greater than the list cost the session has already consumed.